Checking campaign performance, spotting wasted spend, pausing or resuming a campaign, adjusting a budget or targeting, and starting a new campaign are all requests that one Claude marketplace plugin is intended to handle. Questions about who a user's competitors are and which ads are working fall under it too. According to its listing, that plugin is AdWhispr Ads & Marketing Agent.